**Q: I'll be forwarding these TRES Finance links to customers. How will I know what a link from Claude actually filters on without decoding the whole URL?**

The handoff message is meant to tell you. In the TRES Finance plugin for Claude Code, the tres-ledger-link skill instructs Claude to send the URL on its own line so that it is easy to copy. Claude is also told to state briefly which filters are encoded and which org subdomain it used, meaning the first part of `https://<org-subdomain>.tres.finance/ledger`. That summary lets you sanity-check the link before forwarding it to the customer. The skill's example opens: "Built for org `<subdomain>`: filters are platform=ethereum, activities=SPAM, fromDate/toDate Apr 2026 (Custom date), showSpam=true."